To see several agents assigned to one pull request and to watch that pull request move through three steps, a developer can open `pr_review_crew.ipynb` in the `claude_agent_sdk/pr_review_crew/` directory of anthropics/claude-cookbooks. The notebook is listed among the standalone, task-shaped recipes, each of which lives in its own directory, and its title is "Unblocking code review with the Claude Agent SDK".